**Q: I suspect my client and an MCP server disagree on the protocol version. How can I find out which versions the server accepts?**

Call `server/discover` on the server. Its response shows which Model Context Protocol versions the server supports.

If you have already received an `UnsupportedProtocolVersionError`, which has the code `-32022`, the answer is in the error itself: its `data` field lists the server's supported versions. Compare either list with the version your client sends. In protocol version `2026-07-28`, every request carries that value in its `_meta` under `io.modelcontextprotocol/protocolVersion`. A request that omits the field altogether gets a different error, `-32602` (Invalid params).